"Managed MCP platform for 350 sources" is the tagline of an entry in the Claude marketplace that pairs this short description with an "Add to Claude" link. MCP here means Model Context Protocol, and the sources are enterprise data sources. The entry belongs to CData Connect AI, and its address is claude.com/marketplace/plugins/cdata-connect-ai.